**Telling the Claude API which vault to archive**

When archiving a vault (a store of credentials that agents use in sessions), the caller picks the target by putting its unique identifier in the URL. An identifier is a string such as `vlt_011CZkZDLs7fYzm1hXNPeRjv`, which gives the path `/v1/vaults/vlt_011CZkZDLs7fYzm1hXNPeRjv/archive`. That segment of the path is the parameter named `vault_id`, and the beta Archive a Vault endpoint, `POST /v1/vaults/{vault_id}/archive`, has no other path parameter.